**About to merge what `/claude-api user-profiles` generated. I take it attribution goes live the moment this deploys?**

Deploying isn't enough to start it. The code that Claude Code's `/claude-api user-profiles` subcommand writes doesn't send user profile IDs (the `uprof_` values that tie Claude API requests to individual end customers) until you turn on a setting. The subcommand names that setting in its final report, so go back to the report to find it.

Until the setting is on, the new code sends no IDs. Have an engineer review the generated code, turn on the setting, and then check that your end customers' requests carry their IDs.